Time spent in a queue for a crisis helpline can be put to use. While you wait for a responder, you can work step by step through a personal plan for getting through hard moments, and you can do it digitally. This is the free, anonymous safety plan from Koko, which Claude may display alongside helplines. It does not replace the helpline, and anyone in immediate danger should contact emergency services.